When a call to Claude fails in Samuel's Go ticketing system, he can't tell which request the error belongs to. He has added print statements everywhere and written awkward wrappers to control the JSON that gets sent.

The Anthropic Go SDK (anthropic-sdk-go) added client helpers for this kind of work over several releases. Version 1.5.0 (2025-07-03) added `RequestID` to API errors, a debug log helper, and an escape hatch for null slices and maps. Version 1.8.0 (2025-08-08) added optional JSON HTML escaping. Version 1.20.0 (2026-01-29) added the `param.SetJSON` helper.

With 1.5.0 or later, Samuel can log `RequestID` from each API error and use the debug log helper in place of his print statements. For the JSON wrappers, the escaping option needs 1.8.0 and `param.SetJSON` needs 1.20.0, which is the earliest version containing all of these helpers.